**Worked example: a self-review at Airtree with Claude Cowork**

This example follows one employee at Airtree, a venture capital firm, through the self-review workflow that Partner Jackie Vullinghs described to Anthropic. The tool is Claude Cowork, which lets Claude complete tasks autonomously for non-technical knowledge work.

1. **The context already exists.** The employee's goals, metrics and one-on-ones are tracked in Notion, alongside Airtree's performance framework.
2. **The prompt comes from the Head of People.** The employee uses a detailed prompt that Airtree's Head of People created to help people write their self-reviews.
3. **Cowork triangulates.** It draws the Notion material together into a view of the employee's performance, wins and areas for improvement. That view is calibrated to Airtree's frameworks and goals.
4. **A person checks the output.** Airtree's firm-wide rule is that all content generated by Cowork must be verified and reviewed by a human before it is used for decision-making or published.
5. **The saved effort goes elsewhere.** According to Vullinghs, staff now put more time into reflection and better feedback conversations, and not into the writing itself.

Step 4 is not specific to reviews. Vullinghs explained it as part of Airtree's approach to sensitive information: the firm needs to be deliberate and transparent about how AI is used in its workflows, and the people whose information it holds should know there is always a human in the loop when it counts.